A contractor inherits an e-learning platform whose grading helper lets Claude fix students' sample code files. Two old modules declare file editing with different identifiers, `text_editor_20241022` and `text_editor_20250124`. She needs to know whether the newer module had abilities that the older one lacked.

Both identifiers are versions of the text editor tool in the Claude API, the Anthropic-defined tool for viewing, creating and editing files. Version `text_editor_20250124` is optimized for Claude Sonnet 3.7, but its capabilities are identical to those of the previous version, `text_editor_20241022`. Its change log entry carries the date March 13, 2025 and marks the introduction of standalone documentation for the tool.

For her audit, the two modules face the same commands: `view`, `create`, `str_replace`, `insert` and `undo_edit`. When deciding which version to use now, she should match the tool version with the model she is calling.